**Q: Are there Zoom user endpoints where the scope list stops at `:admin`?**

Several. In the granular OAuth scopes reference of the partner-built Zoom plugin for Claude (anthropics/knowledge-work-plugins), some Zoom Users endpoints list an unsuffixed scope and an `:admin` scope but no `:master` one. They include:

- Getting and updating presence status: `user:read:presence_status` and `user:update:presence_status`.
- Checking a user email: `user:read:email`.
- Checking a user's PM room: `user:read:pm_room`.
- Listing a user's collaboration devices: `user:read:list_collaboration_devices`.
- Getting collaboration device detail: `user:read:collaboration_device`.

"Check a user email", for example, appears as `user:read:email` and `user:read:email:admin` only. By contrast, updating a user's email does list `user:update:email:master`.